**`time_bucket_width` and the conditions it brings**

`time_bucket_width` is optional in Claude's beta Usage and Cost Analytics API and has no default value. Leaving it out produces totals for the whole range, and `time_bucket_width=1d` produces daily rows. Once it is set, `ending_at` becomes required. The value `1m` further limits a request to a span of 24 hours. Its predecessor in the legacy Usage and Cost API, `bucket_width`, defaulted to `1d`.